**Q: Our serializer always writes out nested objects, so image transformation settings go to Claude's beta Messages API as `{}` when we have nothing to configure. I assume that behaves the same as leaving the field out?**

Yes, an empty object is equivalent to omitting the field. The object in question is `BetaImageTransformationsParam`, which configures the transformations the server applies to an image before the model observes it. It works as a set of condition-and-action pairs: each key names a condition that the server transforms images for, and the value under that key selects which transformation is applied. Any key you omit keeps its default behavior, so `{}` leaves every condition at its default. Setting one key changes that condition only.